**Q: What happens if I run a Champion Kit command in Claude Code with no arguments? And if I accept the defaults, does it go off and do everything?**

Type a command bare, like `/champion-kit:hackathon`, and it states in one line what it will make, looks at your repo for sensible defaults, and asks a few questions one at a time. Where there are a few clear choices, you pick from a short list. Saying "go" takes the defaults. If you add answers after the command, it asks only for what's missing.

Saying "go" doesn't approve everything, though. Reading your git history, issues, chat or session transcripts, creating a calendar event, and writing any file all still wait for your own yes.